**`permission_denials` in `claude -p`**

`permission_denials` gained a new kind of entry in Claude Code 2.1.361, released January 6, 2027. That version changed `claude -p` to list in `permission_denials` the sites that the sandbox blocked. Someone who needs to know which sites were blocked during a `claude -p` run can read them there.